An attorney at a medical device maker has decided that the company will respond to a proposed rule, and he worries that colleagues will see the draft too late to review it. The `comments` skill in the regulatory-legal plugin, part of Anthropic's claude-for-legal repository, builds in time for this. When a decision is logged as "filing", the skill updates the tracker and prompts for a filing deadline reminder. That reminder falls at the comment deadline minus 5 business days, and those days are set aside for internal review. He logs the decision this way and answers the prompt that follows:

```
/regulatory-legal:comments --decide CMT-001
Decision: filing
Rationale: "Filing comment on Section 3"
```

The reminder prompt is tied to the "filing" decision.